# Worked example: from a scratch question to a team task in Claude Tag

You keep a public Slack channel shared only with Claude (Claude Tag, addressed as `@Claude`). A vague suspicion about the export flow isn't ready for a team channel, so you ask in your own:

```text
@Claude summarize the last week of #product-feedback and pull out anything about the export flow.
```

Naming `#product-feedback` works because Claude's Slack search covers the workspace's public channels. Had you needed that channel's full history rather than what search finds, Claude would have to be a member of it too.

The thread grows into a reproducible bug, and there are two ways to pass it on.

**If your teammate Marta owns the fix,** invite her to your channel; since it is public, sending her the thread link also works. Then request a handoff summary in the thread:

```text
@Claude summarize this thread for Marta: what's been tried, what's decided, and what's still open.
```

Marta gets the state of the work in one message, with the full history above it. Anyone in the channel can steer a session by replying in its thread, so she carries on without re-mentioning @Claude or starting over.

**If the bug belongs in a team channel,** fork the thread instead of inviting Marta:

```text
@Claude !fork #export-team summarize the export-flow bug for the team: what's been tried, what's decided, and what's still open.
```

Claude opens a new thread in `#export-team` with your thread as background and leaves a link in your channel. The fork runs only if your channel is public and the target is a public channel that both you and Claude are in.